**Worked Example: From a Stock Check to a Closed Month**

Consider a hypothetical seller who has connected a Seller Central account to Claude with Amazon Selling Partner, a beta plugin on the Claude marketplace. This example follows three tasks, each using a component as the plugin's marketplace page describes it.

**Task 1: Look for stockout risk.** Unsure whether current stock will last, the seller runs a slash command:

```
/sp-stockout-check
```

The command checks the seller's FBA inventory for the risk of running out and offers restock or price options, subject to the seller's approval. Suppose that the seller decides to restock.

**Task 2: Send inventory in.** Restocking here means shipping goods to Amazon's fulfillment network, which is the territory of the `fba-inbound-management` skill. It guides the seller through the process end-to-end, covering these stages among others:

1. Creating an inbound plan
2. Packing
3. Placement
4. Transportation
5. Delivery windows
6. Shipment confirmation

**Task 3: Close the month.** Once the month has ended, the seller turns to `finance-month-end-closer`. This skill closes and reconciles a completed Amazon month. To do so, it retrieves the month's activity, the settlements that overlap the month, the balances carried across month boundaries and the statuses of payouts.

The three components cover different ground: the command assesses inventory risk, the inbound skill walks through a shipment, and the finance skill deals with a month that is already complete.